# Troubleshooting: Claude Tag did not answer my comment on a page

**Symptom.** You left a comment on a claude.ai-hosted page linked in Slack, and no answer came from Claude.

**Was the comment sent to Claude?** A comment is directed to Claude when you send it with **Send to Claude** or mention `@claude` in its text. Start it on the part of the page you want changed and use one of those two methods.

**Can you post in the source channel?** Commenting and sending to Claude have different requirements. Being able to open the page lets you comment. Sending a comment to Claude is open to people who can post in the Slack channel the page came from.

**Where was the page made?** Claude Tag, Claude in Slack, watches for comments on pages it published from a channel or from a thread in a channel. Two cases fall outside that: a page Claude published in a direct message, and an artifact you published from your own Claude Code session and then linked in Slack. For either one, return to the conversation where the page was made and ask for the change there.

**Did someone turn watching off?** A teammate may have asked Claude in the Slack thread to stop watching the page, which keeps its comments from reaching Claude.

**Fix.** For a page from a channel or channel thread, repeat the request in the Slack thread. Claude receives messages there whether it is watching the page or not, and the link it posted earlier lets it pick the page back up.